A customer linked through Claude Platform Linked billing (beta) may have an access token but no refresh token to renew it with. There are two conditions to check. One is whether the customer's approval covered `billing:attribution offline_access` or omitted `offline_access`; an omission is fixed by a second approval, which swaps in a new connection (the record between their Claude organization and your user profile) without unlinking them. The other is on your side: the app needs **Offline access** turned on.